`organization_type_not_supported` is an error code that the Claude API's beta List Effective Spend Limits endpoint can return, and its HTTP status is 400. The endpoint, `GET /v1/organizations/spend_limits/effective`, lists the spend limit that applies to each member along with that member's spend so far in the period. Only Claude Enterprise organizations are supported; Claude Console organizations are not. The code itself is found in the response body as the value of `error.details.error_code`.